**Questions and answers about the Voice Cleaner plugin in the Claude marketplace**

*I recorded an interview in a fairly noisy room and it's sitting in my MegaScenes library. Is there something in the Claude marketplace that can tidy up the audio, and where does the result end up?*

Voice Cleaner is the plugin for that. Its listing in the Claude marketplace says that it takes an audio or video file from your MegaScenes library and removes the background noise from the speech in it. When the plugin finishes, it saves the cleaned copy back to that same library, so you find the result in MegaScenes as well. Your interview qualifies whether you recorded it as sound only or as video, because the plugin accepts both kinds of file.

*Does cleaning a video with Voice Cleaner alter the image? I assumed it reprocesses everything.*

No, the image is left alone. According to the plugin's listing in the Claude marketplace, "In a video the picture stays exactly the same and only the sound track is replaced." Voice Cleaner works on the speech in a video file from your MegaScenes library, takes the background noise out of it, and swaps the cleaned audio in for the original sound track. The copy that it saves to your MegaScenes library therefore looks identical to the video you started with, and the only difference is in what you hear.